For one conversation or Cowork task in which Claude should neither draw on what it remembers nor save anything new, there is no need to change account-wide settings, and every other chat and task keeps working as before. The choice has to be made at the start, because it locks once the chat or task begins. For single chats it works on the web, in Claude Desktop, and in the latest Claude Mobile version. The control is "Memory" in the "+" menu of a new chat, switched off.